**Whole-folder processing in the Claude desktop app**

Claude Cowork in the Claude desktop app can process an entire folder of audit documents at once. The folder may mix policies, procedures, contracts, evidence, and scans. Claude reads each file to understand what it is, which means the user does not have to rename or sort anything before starting the task. A file called "scan0042.pdf" can go in exactly as it is.